**A "tool" called PreToolUse in the dashboard**

Dmitri's monitoring panel for a TypeScript Agent SDK app lists running tools by name. One morning it shows an entry named `PreToolUse`, which is not a tool his agent has. The entry is a heartbeat, a `tool_progress` message with `heartbeat: true` that signals liveness, and it came from a hook.

On Agent SDK v0.3.323 or later, a heartbeat whose `tool_use_id` begins with `hook-` is sent for a long-running hook, not for a tool call. In that case `tool_name` holds the hook event name, such as `PreToolUse`. Checking the prefix lets Dmitri label these rows correctly:

```typescript
if (message.type === "tool_progress" && message.heartbeat) {
  const kind = message.tool_use_id.startsWith("hook-") ? "hook" : "tool";
  console.log(`${kind} ${message.tool_name}: ${message.elapsed_time_seconds}s`);
}
```